By habit, the developers of a car-rental assistant encrypt every S3 upload with their team's favorite KMS key. They are about to do the same for replies to cases in the bucket they connected to Claude Platform.

That habit breaks things here. With Enterprise Frontier Safeguards (EFS, in beta) customer-owned storage, your team's Safety Case responses go under `review-responses/`, and Anthropic can't read a response encrypted under another KMS key. Write each response with the bucket's default encryption.

To be able to write at all, a user needs two permissions in their own IAM policy, on top of the read permissions for Transcripts and Safety Cases:

- `s3:PutObject` on `review-responses/*`
- `kms:GenerateDataKey` on the bucket's key

The resources that the setup file created need no edits, and no other prefix should be granted.